**Approving or rejecting a tool call in TypeScript**

A TypeScript application on the Claude Agent SDK stops a tool call, and tells Claude why, by having its `canUseTool` callback return an object with `behavior: "deny"` and a `message`. To let the call proceed, the callback returns `behavior: "allow"` and puts the tool's parameters, unchanged or edited, in `updatedInput`. In this fragment, `prompt` is the application's own helper for reading an answer from the terminal.

```typescript
canUseTool: async (toolName, input) => {
  const response = await prompt("Allow this action? (y/n): ");
  if (response.toLowerCase() === "y") {
    return { behavior: "allow", updatedInput: input };
  } else {
    return { behavior: "deny", message: "User denied this action" };
  }
}
```